Comparing a user's local copy of a document with its Compliance API record can show a different size and hash although the name matches. For Claude Enterprise files, the name and `mime_type` may reflect the uploaded format while claude.ai holds different content, so the returned bytes are the reliable guide to the real format. The mismatch arises because the stored content, not the uploaded file, is what `size_bytes` and `md5` measure.